**Same skill, different result on different versions**

A skill that bundles a `.docx` document, a database, or a `.webp` media file can show **Caution** on one computer and **Pass** on another. The app version explains it. Skill scanning in Claude Desktop on third-party (3P) marks such a skill **Caution** before 20.10192.0. From 20.10192.0 on, a skill or plugin with these files receives **Pass**, provided everything else in it passes and each file starts the way its type normally does. Macro-capable Office files such as `.docm` still lead to **Caution**.